**What does "always-on" mean in a Claude Code plugin's projected token cost?**

*I ran `claude plugin details` on my plugin and got this line. Which number should I care about as the author?*

```text
  Always-on:   ~146 tok   added to every session
```

Care about that one. The always-on figure is the number of tokens the plugin adds to every session where it is enabled, whether or not any of its components run. It is made up of the names of the plugin's skills, agents and commands, plus their `description` and `when_to_use` frontmatter. Because each person with the plugin enabled carries this cost in every session, it is the number an author should work to reduce. The figure is an estimate and may differ from actual usage.